**Q: Miro plugin for Claude Code: how many skills, and what are they called?**

The Miro plugin, which connects Claude Code to Miro boards, includes six custom skills, each named as a slash command:

- `/miro-browse` explores and summarizes what is on a board.
- `/miro-diagram` creates and updates diagrams.
- `/miro-doc` writes documents on the canvas.
- `/miro-table` builds structured tables.
- `/miro-code-spec` extracts board content into local spec files.
- `/miro-code-review` turns a pull request into a visual code review on a board.

The last two, `/miro-code-spec` and `/miro-code-review`, are the ones meant for development workflows.